Where does the parsed answer end up after a structured outputs call in Python? Structured outputs are the Claude API feature that holds a response to a JSON schema. With the Anthropic Python SDK, the developer passes a Pydantic model as `output_format` to `client.messages.parse()`, keeps the returned object in a variable such as `response`, and finds the structured result at `response.parsed_output`.

```python
from pydantic import BaseModel

client = Anthropic()


class APIError(BaseModel):
    code: str
    detail: str


response = client.messages.parse(
    model="claude-opus-5-6",
    max_tokens=1024,
    output_format=APIError,
    messages=[
        {"role": "user", "content": "Write an API error for an invalid email."}
    ],
)

print(response.parsed_output)
```